**Q: I told Claude Tag something in our channel. Where does that feedback actually end up?**

Claude Tag learns from the feedback people give it in a channel, and what you tell it goes to one of two places: memory or channel instructions. Memory is written by Claude, either on its own or when someone asks, and it is advisory. Channel instructions are written deliberately by a person on the channel's settings page, and Claude reads them in every new thread. When the two disagree, channel instructions outrank memory. If you spoke to Claude in the channel and it kept the lesson, that lesson sits in memory. To get the stronger treatment, a person has to put the rule into the instructions.